A browser toolset, computer toolset or other runnable toolset has to be given to an Anthropic Python SDK tool runner at creation, because the runner keeps the toolsets it started with and its methods for changing tools mid-run can neither add nor remove them. Also excluded are a raw definition of a toolset the runner already has and any tool named like one of its toolsets. What can join mid-run are function tools and raw tool definitions, each sent to the model in full, through `runner.add_tools()` under the `inline-tools-2026-09-15` beta.